Schema complexity limits in Claude structured outputs protect the Claude API against excessive compilation times, and they come in three layers. The first is explicit: each request may include up to 256 tools with `strict: true`. The second is a set of internal limits on the size of the compiled schemas. The last is a compilation timeout of 180 seconds. Claude 5.5 and earlier models differ in some rules and limits.